A sales operations analyst, Mei, is documenting how her company's Zoom account is configured. She asks a developer to pull the account's indicator configuration programmatically so that she does not have to copy it by hand.

The Zoom Revenue Accelerator API retrieves account indicators settings with one call, whose operation ID is `accountIndicatorsSettings`:

```
GET https://api.zoom.us/v2/zra/settings/indicators
```

It belongs to the Accounts tag, which has only two operations according to the Revenue Accelerator reference in the Zoom plugin, a partner-built Claude plugin in the anthropics/knowledge-work-plugins repository. The other is the older GET `/iq/settings/indicators` (operation ID `accountSettingsIndicatorsDeprecated`), which has the same summary, "Get indicators settings", but is marked deprecated. Mei's developer picks the `/zra/` path for that reason, and checks the operation's page on the Zoom API Hub for the exact scopes before implementing it.